The threat model in Anthropic's find-and-fix loop, described in "Using LLMs to secure source code" (May 27, 2026), is used in two places. In discovery it serves as scope: it partitions the code, prioritizes targets and lets the scan skip what is out of scope, which helps with large codebases that cannot be scanned entirely. In triage it serves as a filter: after a broad scan, it helps calibrate severity to the team's system and environment.